**Q: Our UI grabs the first text block of a streamed Claude reply and shows it as the answer. With web search enabled, users just see "I'll check the current weather in New York City for you." Where did the rest go?**

It comes later in the same stream. Anthropic's example of a streamed web search request on `claude-opus-5-6` contains these content blocks in order:

- Index 0: an introductory `text` block, like the sentence your users see.
- Index 1: the `server_tool_use` block, which is the search call.
- Index 2: the `web_search_tool_result` block, which holds the results.
- Index 3: a `text` block where Claude's answer starts.

The blocks in that example continue through index 17, and the `message_delta` event then reports `stop_reason` `"end_turn"`. Keep reading the Messages API stream past the search blocks until `message_stop` instead of stopping after block 0.